`/ad-spend-to-revenue` is a command in the Windsor.ai for CRM & Pipeline plugin for Claude. It shows ad spend for each platform next to the leads, deals and won revenue that the CRM (customer relationship management system) attributes to that platform. The output also includes cost per lead and return on ad spend.

```
/ad-spend-to-revenue
```